The synthesize-research skill in Anthropic's product-management plugin, which turns interviews, surveys and feedback into structured insights, sets a short rule for its output format. The synthesis should use clear headers and structured formatting. Each finding should also stand on its own, so that a reader can read any single finding and understand it without reading the rest.